**New address in `.env`, and nothing gets answered**

A pest control company routes its dispatch agent through an in-house model gateway, a service that relays model calls. The agent runs on a self-hosted Claude Managed Agents server. The developer kept the default `anthropic` provider and set `ANTHROPIC_BASE_URL` to the gateway's address. Now each turn fails, whatever the technician asks, and the gateway's own records show it refusing something in the requests.

One known cause fits this pattern. A gateway named in `ANTHROPIC_BASE_URL` might reject the server-side fallback field or header. When that rejection is the reason every turn fails, the fix is a single setting in the server's settings file:

```yaml
inference:
  model_fallback: false
```

The developer confirms that the refused item is the fallback field or header, sets `inference.model_fallback` to `false`, restarts the servers, and runs another turn. The setting addresses only this cause of failure.